**Why would a Skill include a function with only comments in its body?**

*New here. I saw an Agent Skill with a Python function that had parameters and defaults but no real logic. Was it unfinished?*

Probably not. Pseudocode or a script with parameters is how an Agent Skill expresses medium freedom, the level between open text guidance and one fixed command. It suits tasks where a preferred pattern exists, some variation is acceptable, or configuration affects behavior. For example:

````markdown
## Generate report

Use this template and customize as needed:

```python
def generate_report(data, format="markdown", include_charts=True):
    # Process data
    # Generate output in specified format
    # Optionally include visualizations
```
````

The signature shows the preferred shape, `format` and `include_charts` are the configuration, and "customize as needed" tells Claude that adapting the template is allowed.